When an invention disclosure arrives, an initial look can cover whether it is novel, whether it is obvious, how it stands under §101, which bar dates apply, how detectable it is and what strategic value it has. The IP Counsel Plugin (`ip-legal`) in Anthropic's claude-for-legal repository performs that six-point review as a first-pass screen, invoked with:

```
/ip-legal:invention-intake [disclosure]
```